**`GetBufferLen()` on `AudioRawData` gives the number of samples, right? (Zoom Video SDK, Windows)**

No, it gives bytes. In the Zoom Video SDK for Windows, `AudioRawData::GetBufferLen()` returns an `unsigned int` holding the buffer size in bytes, and `GetBuffer()` returns a `char*` pointing at the PCM sample buffer itself. The Zoom plugin's raw audio capture guide, in Anthropic's knowledge-work-plugins repository, uses the pair to write audio directly into a binary file:

```cpp
char* buffer = data->GetBuffer();
unsigned int length = data->GetBufferLen();
if (m_outputFile.is_open() && buffer && length > 0) {
    m_outputFile.write(buffer, length);
}
```

Here `data` is the `AudioRawData*` passed to the audio callback, and `m_outputFile` is a `std::ofstream` opened in binary mode.